**Keep-alive requests: results at 5% and 10% of turns paused**

Keep-alive requests are small added calls, sent with `max_tokens` at 1 in Anthropic's test, that refresh the 5-minute prompt cache during a pause. On Claude Sonnet 5.5 they undercut the 1-hour setting when pauses of 6 to 32 minutes were occasional. The average saving on the triage job was 16% with 5% of turns paused and 8% with 10% paused. Anthropic also re-billed each keep-alive session's own tokens at 1-hour cache prices, and that comparison put keep-alive 15% to 16% cheaper and about 10% cheaper respectively.